Most of Tomás's morning in Claude Code is small stuff: renaming a variable, tossing around ideas for a mobile app screen, sketching a first layout. He reads every answer himself and wants less deliberation. In the afternoon he builds a clearly specified feature.

Claude Code's effort level, which trades token spend against capability, can match both halves of his day. `low` suits quick exchanges where you review each result, such as brainstorming, a first sketch, or a rename:

```
/effort low
```

For the afternoon, `medium` suits day-to-day engineering with a clear scope, such as implementing a new feature, on Opus and Sonnet models that default to it (Opus 5.5 and later, Sonnet 5.5 and later). On models with a higher default, such as Opus 4.7, `medium` is meant for cost-sensitive work that can trade off some intelligence.